**The safety design rule in commerce-agents**

One design rule in the CLAUDE.md of anthropics/commerce-agents gathers four safety constraints for the shopping and merchant agents. Third-party content is fenced data. Writes are provenance-gated and capped in code. `checkout` charges nothing; according to the README it renders the cart for the host to complete. Merchant writes apply only through host approval, and the README adds that each one is staged until a person approves it.